**I run print on demand through Printify. With the Create Listing for Etsy plugin, I'd still have to paste the new text into Printify myself, wouldn't I?**

No, the plugin's `printify-listing` skill puts the text back on the product in Printify for you. This skill belongs to Create Listing for Etsy, a plugin in the Claude marketplace. For a Printify product it writes an Etsy title, 13 tags and a description, and then places them on that product in Printify. It is used when a seller works with Printify or print on demand and wants better listing text, which matches the way you run your shop.